**Q: Hi, I just joined a company that uses Claude for Work, and I'm not sure what I'm allowed to use it for. Should I be asking Anthropic or someone here?**

Ask someone at your company. Users of Claude for Work (Team or Enterprise plan) should consult their organization's administrators about Claude usage policies. The reason lies in how responsibility is divided: the customer organization, your employer in this case, maintains control over its Users' data. Anthropic only processes that data to provide the service on the customer's behalf, according to the agreement between the two. Anthropic's Commercial Terms of Service call the organization the "Controller," and Anthropic acts as the "Processor." Your administrators are therefore the people to approach with questions about usage policies.